**Two ways of numbering one history**

Suppose a conversation with `claude-haiku-5-5` has two user messages back to back, followed by an assistant reply with an invalid thinking block. The Claude API's "bound to a different conversation" error folds the second user message into the first, so the position it reports can fall below the reply's index in your `messages` array. A `role: "system"` message gets folded into its predecessor likewise. Counting with every message separate appears elsewhere: in a response where the API dropped blocks (beta header `thinking-binding-controls-2026-08-01`), it is used by the `path` of each `input_transformations` entry.